**Q: We've never set effort in our Claude Sonnet 5.5 requests. Does that matter when we change the model to Claude Sonnet 5.6?**

It does, because the default you've been relying on changes. Claude Sonnet 5.5 and Claude Sonnet 5 both default to `high` effort, while Claude Sonnet 5.6 defaults to `medium`. A request with no effort value therefore runs one way on the old model and another way on the new one.

Effort is the only request parameter that controls how much Claude Sonnet 5.6 thinks. To request `high` explicitly with the Python SDK, set it in `output_config`:

```python
response = client.messages.create(
    model="claude-sonnet-5-6",
    max_tokens=4096,
    messages=[{"role": "user", "content": "Review this migration plan"}],
    output_config={"effort": "high"},
)
```